`usage` on a canceled dream is not necessarily final at the moment of cancellation. A dream is the research-preview Claude Managed Agents job that rebuilds a memory store, and its status switches to `canceled` immediately when you cancel it. In-flight work still has to wind down, so the token fields might continue to update for a few seconds. If you need the final count, keep retrieving the dream by ID, with `client.beta.dreams.retrieve(dream.id)` in Python, until the numbers stop changing.